Compaction on demand, the beta Claude API feature for requesting a server-written summary, accepts a summarization prompt written by the developer. The prompt is meant for cases where the default summary drops something that a later turn needs, and it replaces the default prompt. The feature can also be repeated: a conversation that already begins with a compaction block can be compacted again once it has grown long again.